Consider an Activity Feed reader that saves its position, has its key rotated overnight, and resumes the next morning with the new credential. The saved position is still good, so the reader can pick up where it stopped. The Claude Compliance API allows this because of what its pagination cursors are tied to: they belong to the organization, and the particular key used for the earlier request plays no part in their scope.